RocketReach's enrich-company, one component of its plugin for Claude Code and Cowork, looks up a company profile. It accepts a company name, a domain, a LinkedIn URL or a ticker symbol. The profile it returns includes domain, employee size, location, revenue, industry and other firmographic data, meaning descriptive attributes of a company. The Claude marketplace listing calls this a complete company profile.